**The agent gave a great answer to my test prompt, so my Agent Skill must have triggered, right?**

Not necessarily. For trigger testing, the quality of the answer is not the criterion. An Agent Skill counts as triggered only when the agent loaded the skill's `SKILL.md` file. If the agent went ahead without consulting it, the skill did not trigger, however good the result looked.

To find out which happened, use the observability your agent client offers. Most clients expose something like execution logs, tool call histories or verbose output, and these show which skills were consulted during a run. The details depend on the client, so check its documentation for where that information appears.